A site reliability engineer wants his incident helper in Claude Code to reach the team chat, and he wants some lifecycle automation that applies to that helper only. The helper is a custom subagent, and two frontmatter fields cover this.

The `mcpServers` field adds MCP servers to any that the subagent inherits. Each entry is either the name of an already-configured server, such as `"slack"`, or an inline definition whose key is the server name and whose value is a full MCP server config. The `hooks` field defines lifecycle hooks scoped to that subagent.

Claude Code ignores both fields for subagents that come from a plugin, so he keeps the file in `.claude/agents/` or `~/.claude/agents/`. A plugin author ships hooks in `hooks/hooks.json` and servers in `.mcp.json` instead, and those apply whenever the plugin is enabled.